Renata leads a three-person team that builds booking software for dental clinics. Each developer works with AI differently, and when something goes wrong she has no shared words for explaining where the collaboration broke down.

The 4D Framework for AI Fluency, taught in Claude Academy's AI Fluency for Builders course, gives her team that vocabulary. It has four competencies. Delegation is choosing what AI handles and what a person keeps. Description is telling AI clearly what is needed and how to approach it. Discernment is evaluating the output before acting on it. Diligence is owning the final result fully, whatever part AI played.

When a scheduling feature disappoints, Renata can go through the four with the developer and ask which one needs work: the handoff, the request, the review, or the ownership.